`to_json()` and `to_dict()` are helper methods on the message that `client.messages.create(...)` returns in the Anthropic Python SDK. That message is a Pydantic model. Calling `message.to_json()` serializes the model to JSON, while `message.to_dict()` gives back a plain Python dict.

```python
import anthropic

client = anthropic.Anthropic()
message = client.messages.create(
    model="claude-opus-5-6",
    max_tokens=1024,
    messages=[{"role": "user", "content": "Hello"}],
)
print(message.to_json())  # serialized model
print(message.to_dict())  # plain dict
```